**If we get the number of Claude Enterprise organizations wrong, I figure we can just merge or split them in the admin settings later. How hard is it really?**

Plan on a full rebuild. An organization is the boundary around members, groups, settings, and data, and nothing crosses that boundary, which is why neither change is a quick adjustment.

Splitting one organization into two means standing up a second organization, sorting out domain verification across both, and re-provisioning the members who move. Merging two organizations into one runs into the same wall from the other side. Both changes are disruptive for the people affected, so weigh that cost before you commit to either.